Two of Mei's Go modules live on uncommon hosts and fail to download in her Anthropic-hosted Claude Code cloud environment, which has **Limited** network access. She has already added both hosts to **Allowed domains**, and she wants Go configured correctly before Claude begins, without repeating it by hand.

The environment's setup script runs before Claude starts working, so the setting belongs there. She adds this line above any line that downloads modules, separating the hosts with commas:

```bash
go env -w GOPRIVATE=go.example.com,code.example.org
```

Go skips `sum.golang.org` verification for hosts in `GOPRIVATE`, so only trusted hosts belong in the list.

One trap remains. If Mei also defined `GOPRIVATE` in the environment's environment variables, that value overrides the one from the setup script, so she must add both hosts there as well.